**Q: I understand the main Justice Department feed mixes every division together and leaves the sorting to me. Correct? And is there something just for antitrust?**

Correct, and there is. Per the reg-feed-watcher source catalog in Anthropic's claude-for-legal repository (URLs verified as of May 2026), the DOJ main RSS feed at `https://www.justice.gov/news/rss` carries all DOJ press releases across divisions. The Civil Division, the Antitrust Division (ATR) and the Civil Rights Division all feed into it, and you filter by topic client-side, on your own end.

For antitrust alone, go to `https://www.justice.gov/atr/news-feeds`. That Antitrust Division page lists several Atom/RSS feeds by content type, covering press releases, speeches and statements of interest. Neither option requires authentication.